**A leftover API key beats federation variables in Terraform**

Consider a CI runner that exports the federation environment variables but also still has `ANTHROPIC_API_KEY` set. The Anthropic Terraform provider authenticates with the API key, because it takes the first credential that it finds and federation comes fifth. Ahead of federation are the provider block's own `profile`, `api_key`, or `auth_token` argument, then `ANTHROPIC_API_KEY`, then `ANTHROPIC_AUTH_TOKEN`, then whichever profile `ANTHROPIC_PROFILE` points to. Only the active profile ranks lower, in sixth place. This ranking is the provider's credential lookup order.